**Relative file paths and long runs on a daemon connection**

Although an MCP Inspector load test started from mcpdo executes in the daemon, a relative path for `--load-baseline`, `--load-args-file` or `--load-scenario` refers to the directory you ran the command from. The client process opens and parses the file, and the contents accompany the run. Lengthy durations and multi-stage runs finish intact, since everything fits in one round trip, though the request timeout of the connection applies call by call. The daemon reuses that connection's transport, headers and OAuth tokens for `mcpdo tools/call --load`.